# How to shape what an agent stores with the Claude API memory tool

The memory tool (`memory_20250818`) lets an agent keep notes in a `/memories` directory that persists between sessions. It auto-injects a system prompt that tells the agent to check that directory first. Four further steps control what ends up there.

**1. Say what is worth saving.** One line in the system prompt can steer the content: "Only write down information relevant to <topic> in your memory system." For an agent that reads research reviews, a fitting version is "save comparative findings and key figures, not raw document contents."

**2. Ask for tidiness if clutter appears.** When memory files become messy, try adding:

```text
when editing your memory folder, always try to keep its content up-to-date, coherent and organized. You can rename or delete files that are no longer relevant. Do not create new files unless necessary.
```

This stops half-overlapping notes from piling up as sessions go by.

**3. Try an initializer session.** For work that spans several sessions, dedicate the first one to setup before any substantive work starts. It creates the memory artifacts: a progress log, a feature checklist and references to any setup scripts. Each later session begins by reading them to recover its state, and works within that structure instead of inventing a new layout.

**4. Look after the storage in your own code.** On the client side, track file sizes so that the directory cannot grow without bound. Consider removing files that have gone unaccessed for an extended time. Validate paths against path traversal, meaning a path built to reach files outside the memory directory.

Steps 1 to 3 work through prompts and session design, while step 4 is enforced by the application.